If a developer ran the eval for a Claude-powered app yesterday and still has the results file, that file can serve as the first look at the eval's output. Without such a file, the command gets executed once, which shows both that it functions and how its output is structured. Either route satisfies the initial check in `/claude-api hillclimb`, made while confirming that there is a runnable eval to climb.